**Q: `window.open()` does nothing in my MCP app widget. A plain `<a target="_blank">` link should still work as a fallback, shouldn't it?**

It won't. The `build-mcp-app` skill in the `mcp-server-dev` plugin says both do nothing for the same reason: the widget's iframe sandbox lacks `allow-popups`. Use `app.openLink({url})`, which opens the URL in a new browser tab through the host:

```js
await app.openLink({ url: "https://example.com/cart" });
```

For anchors in rendered HTML, intercept the click, call `preventDefault()`, then call `app.openLink`:

```js
card.querySelector("a").addEventListener("click", (e) => {
  e.preventDefault();
  app.openLink({ url: e.currentTarget.href });
});
```